**Prepping for launch of a ticket router on `claude-haiku-5-5`. How do I deal with odd tickets before they get misrouted?**

Write the handling into the prompt. Claude might misclassify support tickets in several known edge cases, so check your `claude-haiku-5-5` classifier against each:

* Customers make implicit requests and express a need indirectly.
* Customers express dissatisfaction, and the emotion gets priority over the intent.
* Customers raise multiple issues in one interaction, which obscures the primary concern.

That list isn't exhaustive, since other scenarios might be unique to your situation. The remedy is the same for all of them: give explicit instructions or examples in the classification prompt you send to the Claude API, showing how Claude should handle the edge case.